**Removing one Zoom webinar panelist versus all of them**

Two DELETE calls in the Zoom Meetings API remove webinar panelists, and their scope differs. With a panelist ID, `DELETE /webinars/{webinarId}/panelists/{panelistId}` drops a single person; that is `webinarPanelistDelete`. Without the ID, `DELETE /webinars/{webinarId}/panelists` clears every panelist, under the near-identical name `webinarPanelistsDelete`. The shorter path also lists panelists with GET (`webinarPanelists`) and adds them with POST (`webinarPanelistCreate`). These operations are catalogued by the partner-built Zoom plugin in Anthropic's knowledge-work-plugins repository.